User profile changes are discouraged for end customers served with Enterprise Frontier Safeguards (EFS). An end customer is one of your own customers, and that customer's user profile shouldn't change. When a change can't be avoided, a ceiling applies: don't change that end customer's user profile more than once in any 30-day period.